To find out which resource templates (URI templates used to construct resource URIs) a server offers, a Model Context Protocol (MCP) client calls the method `resources/templates/list`. Under version 2026-07-28 the message must contain `jsonrpc: "2.0"`, an `id`, and a `params` object of type `PaginatedRequestParams`, which cannot be omitted. The schema names this client-to-server message `ListResourceTemplatesRequest`.